**`agent-config` and registry changes**

The `agent-config` ConfigMap in the Claude Agent SDK Kubernetes hosting cookbook must be recreated if the image registry variable `$REG` changes later. The gateway reads `AGENT_IMAGE` from this ConfigMap when it spawns agent pods, and that value was built from the registry path as `AGENT_IMAGE=$REG/agent:latest`. Re-running the substitution `sed "s|REGISTRY_URL|$REG|g"` over the manifests, with nothing else, won't repoint the agent pods to the new registry.